To teach Claude a workflow of your own, build a skill folder that follows the skill structure and package that folder as a ZIP file. In Claude, go to Customize > Skills and click "+", followed by "+ Create skill." Choose "Upload a skill" and provide the ZIP. Your skills list then shows the new entry with an on/off toggle. What you have added is a custom skill, and code execution must be enabled for Claude to use it.